Claude Opus 4.8 (`claude-opus-4-8`) supports thinking and yet does not support the `enabled` thinking type, so a check of the overall flag alone would mislead code that needs that variant. The Claude Models API breaks the answer down further: `capabilities.thinking.types` has flags for `enabled` and `adaptive`, and `capabilities.effort` has flags for `low`, `medium`, `high` and `max` beside its own `supported`. In the Anthropic Python SDK, for that model's object `m`:

```python
if caps := m.capabilities:
    caps.thinking.supported                 # True
    caps.thinking.types.enabled.supported   # False
    caps.thinking.types.adaptive.supported  # True
```